**Q: I just opened the SEC compliance checklist in Anthropic's Claude for Financial Advisors plugin. Where does a review start, and does every part apply to every firm?**

A review starts with scope determination, meaning identifying what kind of firm sent the communication. The checklist distinguishes four types: an SEC-registered RIA (registered investment adviser), a state-registered adviser, a dual registrant that is both RIA and broker-dealer, and a broker-dealer only. That answer decides which rules govern.

Not every part applies to everyone. The Marketing Rule's checks consist of the advertisement test plus sections 2–4, which cover the general prohibitions, performance advertising, and testimonials, endorsements and ratings. Section 5, on language red flags, applies to every firm type. The checklist reflects the rules as of July 2026.